**Frequently asked questions: the full report viewer for Claude eval hill-climbing**

Hill-climbing with `/claude-api hillclimb` improves a Claude app round by round against a fixed eval and produces a report, `report.html`. These answers describe the full viewer. The lite report renders no artifacts and only links the trace files.

**My model answers with HTML inside a code fence. Must the runner save it as a file before I can preview it?**
No. A fenced block labelled `html`, `svg` or `json` in an assistant turn's `content` receives a "> Render" toggle automatically, and the runner writes nothing extra. The exception is a turn that carries `attachments`, the list of artifact files referenced by that turn. On such a turn the toggle is suppressed.

**Will attaching many PDFs make `report.html` enormous?**
A size threshold limits the growth. A referenced file under about 2 MB is inlined into `report.html`. A larger file stays as a download link, which keeps the report from ballooning.

**One case's PDF is a link while the others are embedded. Is that a bug?**
Check its size first. A file larger than roughly 2 MB is expected to appear as a download link.

**Can the viewer display an artifact type that it has no slot for?**
It can after a change to the frontend. Edit the `ArtifactView` component in `report/frontend/atoms.jsx`, then rebuild by running `frontend/scripts/build.sh`. The frontend sources are not extracted with the claude-api skill, so do not expect to find them among the skill's extracted files.